Adding up separate savings on paper does not produce a reportable number for a Claude API workload. A developer may have measured three latency changes individually and may want to claim their combined gain, but changes interact. A measured latency search accepts the combined setup only after those changes have been run together on that exact configuration of model, effort and thinking. Until then, the stack does not count.